**Fixing each Claude Code alias to an exact version from PowerShell**

To make Claude Code's Opus, Sonnet and Haiku aliases resolve to chosen versions on Google Cloud's Agent Platform (previously named Vertex AI), give each alias a specific Agent Platform model ID through an environment variable. A PowerShell user would write:

```powershell
$env:ANTHROPIC_DEFAULT_OPUS_MODEL = "claude-opus-4-8"
$env:ANTHROPIC_DEFAULT_SONNET_MODEL = "claude-sonnet-5"
$env:ANTHROPIC_DEFAULT_HAIKU_MODEL = "claude-haiku-4-5@20251001"
```

Bash and Zsh use `export` with the same names and values. Hiding older versions from the `/model` picker is a further option after this step. Together these settings are the `ANTHROPIC_DEFAULT_*_MODEL` pinning variables.